Expiry errors for state handles are covered in the non-normative server guidance of SEP-2567 (created 2026-03-11) for the Model Context Protocol (MCP). When a tool receives a handle, the ID returned earlier by a `create_*` tool, and the state behind it has expired or been destroyed, the error should say exactly that: "basket `bsk_a1b2c3` has expired" rather than "invalid argument". A clear message lets the model recover by calling `create_*` again, whereas an opaque one typically leads to retries or failure.